Asked to audit a publishing house's scripts for outdated desktop automation code, a developer needs to know which strings to search for across the repositories.

On Claude Platform, desktop control through screenshots, mouse and keyboard comes from the computer use tool. Its toolset form is `computer_toolset_20260801`. Two tool versions came before it, and two beta headers are listed for computer use:

- Earlier tool versions: `computer_20251124` and `computer_20250124`
- Beta headers: `computer-use-2025-11-24` and `computer-use-2025-01-24`

An integration built on either earlier version can be moved to the toolset, which is declared as `{"type": "computer_toolset_20260801"}` in `tools` and needs no beta header. The developer should check each script's model before migrating it. Claude Opus 4.7, Claude Opus 4.6, Claude Sonnet 4.6 and Claude Opus 4.5 support computer use only through `computer_20251124`, so scripts that stay on those models use that version.